A developer at a car rental agency has a lookup that fails when a booking number is mistyped. His workaround returns an empty string, which tells Claude nothing about the problem or how to recover.

The Messages API has a way to report a failed tool call. The code sends an ordinary `tool_result` block, the block that carries a tool's answer back to Claude, with the error message as its content and `is_error: true` added. The message should say what went wrong and what Claude should try next:

```json
{
  "type": "tool_result",
  "tool_use_id": "toolu_03",
  "content": "get_booking failed: no booking B-4471. Ask the customer to confirm the number.",
  "is_error": true
}
```

The `tool_use_id` holds the `id` of the call that failed. When Claude requested several tools together, this block goes in one user message with the other results.